**Comparing spend, reach and conversion across ad platforms in Claude Cowork**

When the job is to line up spend, reach and conversion from several platforms and write up the result, Claude Cowork users have a prebuilt structure available in the Marketing plugin's performance-reporting skills. For a report that lays out key metrics, analyzes trends, names the wins and the misses, and ranks recommendations by priority, the skill to run is `/performance-report`.